**Claude Models on Google Cloud (Google managed) and beta headers**

Claude Models on Google Cloud (Google managed) reads just one `anthropic-beta` header per request and ignores any others. That header names the experimental Claude features to enable, so betas placed in the ignored headers don't take effect. Several betas therefore belong in a single header, separated by commas:

```http
anthropic-beta: feature1,feature2,feature3
```